Showing Claude Managed Agents response text as it grows, then swapping in the final version, can be done without an SDK helper. The swap occurs when the buffered `agent.message` has an `id` equal to one recorded earlier from `event_start`: the preview is dropped and the message content is displayed. Until then, every `event_delta` adds its `delta.content.text` under the key `(event_id, delta.index)`, with the first fragment for an index creating the entry. This is the manual accumulate-and-reconcile pattern for event deltas (beta).